**`NewUserMessage` as the container for a RAG turn in Go**

`anthropic.NewUserMessage`, from the Anthropic Go SDK, builds one Claude API user message out of content blocks. For retrieval-augmented generation (RAG) with citations, it receives both the `search_result` block holding the retrieved text and a text block holding the question:

```go
msg := anthropic.NewUserMessage(
    anthropic.ContentBlockParamUnion{OfSearchResult: &anthropic.SearchResultBlockParam{
        Source:    "https://docs.example.com/auth",
        Title:     "Authentication",
        Content:   []anthropic.TextBlockParam{{Text: "Send the API key in the Authorization header."}},
        Citations: anthropic.CitationsConfigParam{Enabled: anthropic.Bool(true)},
    }},
    anthropic.NewTextBlock("How do I authenticate?"),
)
```

Cited text is then returned in `Citations` on each response `TextBlock`.